For her Year 8 science class, Hannah needs a quiz by tomorrow. Her draft request to Claude, Anthropic's AI model, is "make a quiz about cells." She has a clear picture in her head of the length, the question style and the topics covered, yet none of it appears in those five words.

Effective prompt design, meaning the way instructions to Claude are written, calls for very specific instructions about exactly what the user would like Claude to do. Claude has no context about Hannah or her class, so details she leaves unstated are details it doesn't have. She can spell them out in plain English:

```
Write 10 multiple-choice questions on plant and animal cell
parts for 12-year-olds. Give four options per question and
put the answer key at the end.
```

The revised request fixes the number, format, topic, audience and layout.